/where-things-live and /org-voice-guide are the two setup skills in the Claude for Nonprofits fundraising plugin for Claude Cowork. The first creates a map of where the organization keeps each kind of record. The second creates a voice guide that captures the organization's writing style. This setup is done once, at the start, because every other skill in the plugin, including /funder-and-grant-research and /grant-reporting, uses both the map and the guide.